**Signs that a task should be delegated**

Three questions help decide whether work in Claude Code should leave the main conversation. Will it generate lengthy output, like logs or test results, that the main context has no use for? Should it run with a restricted set of tools? Can it stand on its own and be reported back as a summary? A yes to any of them points toward a subagent, an assistant that does the job in a separate context window.